**Some Claude trace export errors have no status code at all. I'm writing a runbook for our network team. What does each one point to?**

Four Claude OpenTelemetry delivery errors sit at the network level, and each has its own likely cause:

| Error | Likely cause |
| --- | --- |
| Invalid address | The hostname doesn't exist or doesn't resolve to a public IP address |
| Temporary DNS failure | The DNS lookup failed, for example because the DNS server returned an error |
| TLS failure | A TLS problem, such as one with the endpoint's certificate |
| Connection failure | The Claude API couldn't connect to the endpoint |

The Claude API retries all four later, a limited number of times. If every delivery fails for 24 hours, it disables the destination.